Writing both a JSON schema and a function implementation is the normal cost of giving Claude a custom tool through the Claude API. One tool removes the first of those two jobs: the built-in text editor tool. Its schema is knowledge Claude already has, and a request only needs a short stub that points to it. The second job remains, so the developer still codes the functions that create files, read directories, replace text and so on.